**Common files, separate conversations**

Agents cooperating in one Claude Managed Agents (beta) session have a sandbox, a filesystem, and vault credentials in common. A reviewer agent and a test-writing agent therefore work against the same files. Their conversation histories stay apart, because every agent's activity takes place in a separate event stream with isolated context. That per-agent stream is called a session thread.